**Q: How do I switch from my school's Claude account back to my old one?**

Click the profile icon showing your initials in the bottom left corner. From there you can toggle between your university's Claude for Education account and your previous account. This option applies when two things are true: you had an existing Free, Pro, or Team account under your university email, and you were added to the university's single sign-on (SSO) application. Users in that group keep access to their earlier account after the university enforces SSO, so both accounts remain reachable through the same profile icon.